# Pull request description: fix credentials for our Claude Compliance API reader

## Problem

Two jobs receive 403 `permission_error` responses from Anthropic's Compliance API.

The settings job calls `GET /v1/compliance/organizations/{organization_id}/settings` and gets this body on every run:

```text
Missing required scopes. Got: ['read:compliance_org_settings'] Needed one of: ['read:compliance_org_data', 'read:org_audit']
```

The only scope on its key has been retired and authorizes nothing. The endpoint takes `read:compliance_org_data`, like the other organization endpoints.

The project listing job sends a Console Admin API key (`sk-ant-admin01-...`) that was made on the Admin keys page in the Claude Console. A key from that page cannot hold `read:compliance_user_data`, the scope behind projects, chats, messages, files, artifacts, sessions, organization users, user preferences and group members.

## Changes

1. The settings job reads a new Compliance Access Key created with `read:compliance_org_data` selected. Editing the existing key was impossible, since these keys' scopes are immutable after creation. The retired scope is also unavailable to select on a new key.
2. The project listing job uses a Compliance Access Key (`sk-ant-api01-...`) created in claude.ai with `read:compliance_user_data` selected.
3. The Console Admin API key now serves only the job that reads the Activity Feed at `GET /v1/compliance/activities`. It carries the feed's scope because it was created while the Compliance API was enabled.

## Rollout order

Create the new keys, deploy this change, and then delete the key that held `read:compliance_org_settings`.

## Not affected

The job that reads roles already has a key with `read:compliance_org_data`, so the retirement does not touch it.